Claude Haiku 5.5, Claude Sonnet 5.5, Claude Opus 5.5, and Claude Fable 5.1 are the only models with preserved thinking on one of the two Bedrock offerings, where it is available through the Messages API. The feature decides whether a model can use a thinking block returned from a previous turn. Models such as Claude Opus 5.6 and Claude Sonnet 5.6 aren't listed for it there. That four-model offering is Amazon Bedrock, not Amazon Bedrock (bedrock-runtime).